Showing progress and preventing timeouts are migration tasks for three kinds of Messages API setup: a client that waits for text, an integration through LiteLLM, and an app that streams summaries. Plan for them when Claude Opus 5.6 replaces Claude Sonnet 5, Claude Sonnet 5.5, or Claude Opus 4.1, 4.5, 4.6, 4.7, 4.8, 5, or 5.5. Separately, and from any model, allow space for lengthy summaries wherever your application uses compaction.